`client.beta.sessions.events.send` posts a message to an existing session on a self-hosted Claude Managed Agents server. In Python, call it inside an event stream that is already open, since a stream carries nothing that happened before it opened. The reply arrives as `agent.message` events:

```python
with client.beta.sessions.events.stream(session_id) as stream:
    client.beta.sessions.events.send(
        session_id,
        events=[
            {
                "type": "user.message",
                "content": [{"type": "text", "text": "Which files did you find?"}],
            },
        ],
    )
    for event in stream:
        if event.type == "agent.message":
            for block in event.content:
                if block.type == "text":
                    print(block.text, end="")
        elif event.type == "session.status_terminated":
            break
        elif event.type == "session.status_idle":
            if event.stop_reason.type != "requires_action":
                break
```